**Turning on OpenTelemetry export for Claude Code**

Sending Claude Code's OpenTelemetry data to an organization's collector starts on the **Telemetry & updates** page of the Enterprise Admin Console, in the **OTLP endpoint** field. The JSON on the **Claude Code** page offers no way to enable the export. It works only for reducing output: a value of `0` or `false` in `env` disables OpenTelemetry or part of its logging. The variables limited in this way are the `OTEL_LOG_` family and `CLAUDE_CODE_ENABLE_TELEMETRY`.